**The three calls inside `--self-test`**

With `--self-test`, the Python script `drop_block_probe.py` makes three short calls to the Claude API to exercise preserved thinking, the check that ties a thinking block to the conversation before it on models such as Claude Fable 5.1:

1. A one-turn conversation that mints a thinking block.
2. An honest replay of that block as turn two, with nothing changed.
3. A replay in which the first user message has been edited.

All three are billed at the target model's normal rates, so state the cost and get approval before running it.